Grace runs a small translation agency and is prototyping a reviewer agent that has finished its own checks and now needs the translator agent's draft. Her workaround is to have the reviewer call a dummy tool over and over until something shows up.

The Claude Cookbook's async multi-agent orchestration recipe (Anthropic Python SDK with asyncio) provides `wait_for_message` for this moment. The tool takes no inputs and blocks until another agent sends a message:

```python
"name": "wait_for_message",
"input_schema": {"type": "object", "properties": {}},
```

It is meant only for an agent that has nothing else to do. Messages also arrive automatically, appended to the result of any other tool call, so a reviewer that still has glossary lookups left should carry on with them and will receive the draft along the way. The recipe's loop gives up a single wait after 60 seconds.